**Worked Example: Watching and Inspecting an Agent Run**

Suppose a developer has set up the computer-use-best-practices demo from Anthropic's claude-quickstarts repository and is being guided by Claude through its `first-run` skill, the instructions for a newcomer's first session. The developer wants to see what the agent actually does.

The run starts with `CU_ENABLE_COMPUTER_USE_TOOLS` set to `false`; the task uses only the headless browser tool, and the developer's screen stays still:

```bash
CU_ENABLE_COMPUTER_USE_TOOLS=false python -m computer_use \
  "Navigate to https://en.wikipedia.org/wiki/Special:Random three times, \
   take a screenshot each time, then summarize what you saw."
```

As output streams, Claude explains how to read it:

- dim text is the model's thinking
- cyan lines are tool calls
- yellow lines are tool results
- a `[usage]` line also appears

When the task completes, Claude draws attention to the printed `trajectory: runs/...` path.

To review the run, the developer opens the trajectory viewer:

```bash
python -m streamlit run dev_ui/trajectory_viewer/app.py
```

In the sidebar they choose the newest run. Expanding the System prompt section reveals the exact instructions the model received, and scrolling through the turns shows each screenshot inline, including the ones taken of the random Wikipedia pages.

The developer may then want to try a tool directly instead of through the model. The demo's tool panel, another dev UI, serves that purpose, since it lets a person call every tool by hand with no model in the loop:

```bash
python -m uvicorn dev_ui.tool_panel.server:app --reload
```